The compliance-check skill in Anthropic's Legal Productivity Plugin specifies what to record when logging a data subject request, an individual's request about their personal data. The log entry has six fields: date received, request type, requester identity, applicable regulation, response deadline and assigned handler. Logging is the fourth and final step of the intake that the skill describes.